# Decision guide: will Claude Desktop show my gateway's limits to users?

Claude Desktop can tell users on an LLM gateway where they stand. **Settings > Usage** gives the share used, the reset time, and the spend, and a notice above the message box appears as a limit gets close. Two questions determine what an administrator has to do.

## Which gateway do you run?

- **A Claude apps gateway that sets a spend limit:** there is nothing more to configure.
- **Any other LLM gateway:** it must answer Claude Desktop's usage request. That means serving `GET /api/oauth/usage` under the gateway's base URL and replying with the user's limits.

## How do users authenticate?

- **Single sign-on with your identity provider:** devices need Claude Desktop 19.56994.0 or later.
- **A credential helper:** the requirement is the same, 19.56994.0 or later.
- **Sign-in that the gateway runs itself:** the notice above the message box needs 19.56994.0 or later. Earlier versions show the limits under **Settings > Usage**.
- **A static API key, or the `x-api-key` auth scheme:** Claude Desktop doesn't request the limits, so serving the usage endpoint gives these users nothing to see.

## Applying the answers

A team with its own gateway and single sign-on through its identity provider has two tasks: answer the usage request and bring devices to 19.56994.0 or later. A team whose gateway runs its own sign-in can already point users on older versions to the settings page, and it updates devices to get the notice as well. A team that distributes static API keys has to move to one of the other authentication methods before the app asks for limits.